**I figured a streamed Claude reply would be bare JSON lines. What are these `event:` lines, and is there an order to them?**

With `"stream": true`, the Claude Messages API replies in Server-Sent Events (SSE). Each event has an `event:` line giving its name, then a `data:` line of JSON whose `type` repeats that name:

```
event: content_block_stop
data: {"type":"content_block_stop","index":0}
```

A streamed text response runs in this order:

1. `message_start`
2. `content_block_start`
3. `content_block_delta`
4. `content_block_stop`
5. `message_delta`
6. `message_stop`

The message-level events wrap the block-level ones. Since the name appears in both lines, a parser can identify an event from either the `event:` line or the JSON `type`.